**Is any pairing of API and model past the preview stage for tunnels?**

No pairing is. Take either the Messages API or Claude Managed Agents, combine it with any model, for example `claude-sonnet-5-6` or `claude-opus-4-8`, and access to private Model Context Protocol (MCP) servers through Claude Platform has one and the same status. The feature is MCP tunnels and the status is research preview. Anthropic may change or discontinue the feature at any time, and Cloudflare, the third-party network provider, makes no availability commitment for the underlying transport.